# Worked Example: A Zoom WebSocket That Receives Nothing

A developer has a Zoom WebSockets event subscription and a client that is connected, but no events show up during testing. To diagnose it, the developer uses the WebSockets troubleshooting guide in the Zoom plugin for Claude, a partner-built plugin in Anthropic's knowledge-work-plugins GitHub repository.

**Matching the symptom.** The guide gives quick diagnostics for three issues: finding the WebSocket URL, disconnects and reconnect loops, and receiving no events. This client is connected and is not dropping, so the third entry is the relevant one.

**Listing the suspects.** Two common causes are given for an empty stream. One is a mismatch between the subscribed event topics, meaning the kinds of event the subscription asked for, and the thing being tested. The other is that the app or the subscription is not enabled, or not deployed, as the account's settings require.

**Checking the topics.** Following the guide's first fix, the developer opens Marketplace and confirms which topics the subscription actually includes. Suppose the action used in testing turns out not to be among them. The developer then generates an event that was subscribed to and watches the connection again.

**Checking the client.** The guide's second fix is to log raw incoming messages and validate parsing. With logging in place, the developer can see whether messages reach the client at all, and whether the parsing code handles the ones that do.

If the topics match and the raw log stays empty, the remaining listed cause is the app's or subscription's enablement and deployment state under the account settings.